Hana's documentation agent sometimes starts longer jobs in the background, and her log viewer shows their events mixed together. She cannot tell which event belongs to which job or where a job begins.

In the beta Claude Managed Agents API, such a job is a workflow run: background work that the session's agent starts, carrying out a plan that is a program the agent wrote. Every run opens with a `workflow_run.created` event, emitted once per run and before any of that run's other `workflow_run.*` events.

The grouping key is `workflow_run_id`. The same value appears on all of a run's `workflow_run.*` events, so Hana's viewer can start a new group at each `workflow_run.created` and file later events under the matching ID. She retrieves them with `GET /v1/sessions/{session_id}/events` and the header `anthropic-beta: managed-agents-2026-04-01`.